**Q: My teammate wants to flip our Claude tracing to Full content. What do we gain, and is there anything to check first?**

Full content (`content` in the Anthropic SDK) puts model prompts and responses into your Claude API OpenTelemetry spans, which the default Metadata only mode omits. That lets you do three more things: work out why a run failed or was slow, read conversations in full, and build evals from real traces.

Before switching, look at where that text ends up. Your observability platform stores it, and the platform's own access and retention settings apply. Confirm that those settings meet your organization's requirements. The mode is set for each destination and each SDK client.